A social media editor uses her company's image library daily and wonders whether it will ever help draft posts or let her search by simply asking for what she wants.

For Wedia's digital asset management platform, Anthropic's Wedia Group case study lists these as plans, not as finished features. Wedia said it planned to expand Claude's role in three directions: generating social media content, providing AI-assisted creative collaboration tools, and developing more intuitive, conversational search interfaces.

The company described Claude as a key enabler of its product roadmap, with a focus on creative professionals. The stated aim of the planned work was to free creatives to focus on higher-value tasks. At the time of the case study, Claude's role at Wedia was analyzing images, generating metadata and translating it.